**Q: We're adding MCP to our AI app. I assumed the protocol would tell us how to feed the fetched data into our model and how to manage it afterwards. Where are those rules?**

There aren't any. The Model Context Protocol (MCP) focuses solely on the protocol for context exchange, meaning how context passes between MCP servers and MCP clients. It does not dictate how an AI application uses LLMs, and it does not dictate how the application manages the context it receives.

In MCP terms your app is the MCP host, the AI application that coordinates MCP clients. A client obtains context from a server for the host to use, and what happens to that context next is your application's design decision.